`session.error` is the event a thread's stream receives in Claude Managed Agents (beta) when something the session depends on fails, such as the model, an MCP server, credentials or billing. It goes to the stream of the thread that is failing. By itself it doesn't end a workflow run, the background execution of a program the agent wrote to run many agents. The run ends with `program_error` if the failure makes one of the run's threads fail and the workflow lets that thread's failure end the run.